Customers of a bookkeeping startup ask its agent a question, then follow up later. The follow-up often lands on a different autoscaled worker, so the developer, Wen, has been pasting the earlier exchange into each new prompt by hand.

With the Claude Agent SDK, Wen can resume the session from a session store, a backend of her own that holds mirrored transcripts. After a first `query()` that ran with the store attached, she calls `query()` again with the same store plus `resume` set to the session ID. The options in TypeScript:

```typescript
options: { sessionStore: store, resume: sessionId }
```

And in Python:

```python
ClaudeAgentOptions(session_store=store, resume=session_id)
```

The SDK then loads the transcript from the store instead of the local filesystem, and the agent has full context from the earlier call. The store key encodes the working directory, so the resuming worker should run from a working directory matching the original run's.